# How to Check a Protocol Foundation Draft

The clinical-trial-protocol skill in the anthropics/healthcare repository gives Claude a list of quality checks to verify before finalizing Step 2, the Protocol Foundation, which drafts a title page and Sections 1-6 of a clinical trial protocol. The same list can be followed when reading `waypoints/02_protocol_foundation.md`.

**1. Inspect the front matter.** Seven elements belong on the title page: the metadata table, protocol ID, confidentiality statement, sponsor information, title, regulatory IDs and footer. Confirm that all six sections come after it.

**2. Count.** Three parts of the draft have numeric targets.

| Item | Target |
|---|---|
| Schedule of Activities table | 20-30 rows, 12-20 columns |
| Inclusion criteria | 10-15 detailed items with specific values |
| Exclusion criteria | 15-30 detailed items covering all categories |

**3. Cross-read for consistency.** Set the synopsis table beside the objectives/endpoints table and confirm that they match.

**4. Trace the evidence.** The study design rationale should reference the findings of Phase 1, meaning the skill's own earlier research phase. The background section should use that research extensively.

**5. Check the vocabulary.** The skill handles both medical devices and drugs, so the terminology has to be correct for the type of intervention.

Passing these checks does not make the protocol final. The notes that Step 2 writes into `waypoints/02_protocol_metadata.json` call it a "DRAFT for planning purposes" and list what is outstanding: "Requires biostatistician review", "Requires IRB approval", "Requires FDA feedback" and "Sponsor TBD items require completion".